Thread-level `usage` is a typed, cumulative record carried by every Managed Agents session thread, whereas `session.usage` totals the whole team. It attributes spend per delegation rather than only per session, and it can feed production telemetry. This Python example uses the beta SDK namespace, with `BETAS` as the value passed to `betas`; `list_cost.amount` is an integer string in cents.

```python
session_usage = client.beta.sessions.retrieve(session_id, betas=BETAS).usage
threads = list(client.beta.sessions.threads.list(session_id, betas=BETAS))
for t in threads:
    print(t.usage.output_tokens, float(t.usage.list_cost.amount) / 100)
print(float(session_usage.list_cost.amount) / 100)
```